Claude Opus 5.6, a model built for long-running agentic coding and knowledge work, adds two capabilities. First, it can build 3D scenes, simulations, and animated explainers, and it does so by writing code. Second, it can reason about physical parts, including how they fit with one another and how they work together.